**Keep your own copy of credentials sent to an Inference hooks server**

After a save, the Inference hooks endpoint dialog box in Claude Enterprise lists header names but no values, which are encrypted and can't be read back. The values will be needed again, though. A connection test uses what is in the form, so they must be re-entered beforehand. Any saved header change needs every value. Pointing to a new endpoint URL wipes them, which prevents sending credentials to a different destination. The control involved is **Custom request headers**, limited to 16 static headers that let the AI security server authenticate the caller.